In a multiagent session of Claude Managed Agents (beta), `web_fetch` opens a URL received from another agent only if the URL reached that agent through an accepted source, such as user message text or the address of a web search result. The result of a custom tool that was called directly is one of those sources, unless it is marked `is_error: true`. It qualifies even if Claude wrote the text in it, which happens, for example, when the tool repeats its input back as its result.